**Edits to generated files in anthropic-sdk-python**

Edits to generated files in anthropic-sdk-python survive regeneration, because new output from the code generator is merged with them. The merge can conflict, however, and the repository's CLAUDE.md sums up the risk as "Where the lines go matters, not how many." Changing lines that the generator writes, such as a method's parameters or the way it builds the request, is likely to conflict the next time the OpenAPI spec changes. Adding lines of one's own, such as a new method or a block inside a method body, is usually fine, even a large one.